Streaming with `fallbacks`, the field of the Claude API's server-side fallback beta, has two pitfalls. The first concerns the tool runner, which works without streaming, but whose stream can fail after a fallback. The second concerns structured outputs. When a refusal arrives partway through a stream, unfinished JSON can come before the `fallback` block. Code should read the last `text` block in that case.